An architect drafting the design for a public library's catalog assistant has three worries on her whiteboard: the assistant should stay reachable, respond well, and cost a foreseeable amount. She wonders whether the Claude API has a built-in way to weigh those against each other.

Service tiers were made for that purpose. They let an application balance availability, performance and predictable costs according to its needs. Anthropic offers three: Standard, the default for everyday use; Batch, for asynchronous work that can wait; and Priority Tier, whose requests are prioritized over all others.

Her design should record that service tiers are a legacy feature. Priority Tier capacity commitments are no longer sold, and only organizations with an existing commitment can use that tier, through their contract end date. A library without one chooses between Standard and Batch, and contacts Anthropic sales if it needs guaranteed capacity.